**Stating how many files an html-plan plan touches**

"Proposed · 10 files · +5 new · ~4 changed · −1 deleted" is the kind of line that tells the reader of an html-plan page how large a proposed change is. It resembles a diff stat and tallies files and nothing else. Authors produce it with the `doc-changes` element, placed after the `h1` inside `<header>`:

```html
<doc-changes new="5" changed="4" deleted="1"></doc-changes>
```

If no files were deleted, the `deleted` attribute would be omitted, as would any other attribute equal to zero. Decisions are counted by the page itself, so their total does not belong in this element.